YAML frontmatter is where the `multiagent` block sits in an agent file used with `ant apply`. It is the same block that the Python and TypeScript SDKs pass when creating a Claude Managed Agents (beta) agent. This excerpt, with the file's other content omitted, uses the `multiagent_20261001` type and turns on dynamic workflows:

```yaml
---
multiagent:
  type: multiagent_20261001
  workflows:
    type: enabled
---
```